A platform administrator at a game studio wants everyone's coding sessions to begin with the same approval behavior, and her director asks whether the automatic kind can be shut off completely. Claude Code gives admins a setting for each need, according to Anthropic's August 7, 2026 article. To pin an organization-wide default permission mode, she sets `defaultMode` in managed settings. To turn auto mode off entirely, she uses `disableAutoMode`. Auto mode is the permission mode in which a classifier reviews each tool call in place of a prompt. The two settings do different jobs: `defaultMode` fixes which mode is the default, while `disableAutoMode` switches auto mode off. Anthropic points to the auto mode docs for full configuration instructions.